# Decision guide: "Approve automatically" or "Require admin approval" in Claude Team and Enterprise

New member approval is the setting that decides how a Claude Team or Enterprise organization handles people who ask to join. It matters for organization discovery, the feature through which someone signing up with a work email address finds the company's organization and requests membership. An admin picks one of two modes.

| Question | Approve automatically | Require admin approval |
|---|---|---|
| Who decides? | Nobody reviews; the user is added on asking | An admin reviews each request individually |
| When is the user added? | Automatically, upon the request | Only after the admin approves |
| When does billing begin? | As soon as the user joins | When the request is approved |
| No seats available? | Billing auto-expands and a new seat is purchased immediately | A new seat is purchased at the point of approval |

**Choose "Approve automatically"** when people should get in without waiting for an admin. They are placed in the organization's lowest available seat tier. The cost to weigh is that a join can trigger an immediate seat purchase whenever the organization has no free seats.

**Choose "Require admin approval"** when an admin should look at each person before membership and billing start. This mode can still add cost, because approving a request when no seat is available buys one.

The choice reaches further than discovery. The same approval mode also governs invitations that existing members of the organization send. An admin who selects a mode with discovery requests in mind is setting it for member-sent invitations as well.